**Glossary: How Agents Retain and Share Information in Claude Managed Agents**

**Memory.** The feature that lets each agent capture what it learns as it works. Spiral by Every pulls Every's editorial principles and the user's voice from memory and scores each draft against a rubric of the two.

**Dreaming.** The process that refines memory between sessions. It pulls shared learnings across agents and keeps memory up to date. Anthropic presents memory and dreaming together as a memory system for self-improving agents.

**Outcomes.** The feature in which an agent works toward a rubric describing success. Spiral uses it to enforce writing quality, and a draft is returned only if it clears the bar.

**Multiagent orchestration.** The arrangement in which a lead agent delegates pieces of a job to specialist agents.

**Shared filesystem.** The place where specialist agents work in parallel during multiagent orchestration. The specialists also contribute to the lead agent's overall context.

**Persistent events.** One of two reasons a lead agent can check back in with other agents in the middle of a workflow. The other is that every agent remembers what it has done.

**Claude Console.** The place where a developer can trace every step of an orchestrated task. It shows which agent did what, in what order, and why, so the developer can see how the task was delegated and executed.